The token count as it stood before context management was applied has its own field in the Claude API's beta Messages reference. A developer who wants that original figure reads a number called `original_input_tokens`. The field belongs to the object type `BetaCountTokensContextManagementResponse`, where it is listed as `original_input_tokens: number`.